Apps built on the Zoom CoBrowse SDK that restart, or that keep their state in memory, should either persist the mapping between sessions and PINs or avoid gating the agent desk launch strictly on a local PIN check. This advice is one of the fixes that the troubleshooting guide of the Zoom plugin's cobrowse-sdk skill gives for the Zoom-hosted agent desk's `Cobrowse code not found` message, error code `30308`.